**Q: A teammate set `betas` to an empty list on our Claude refusal fallback middleware, and now refusals have no credit token. Related?**

Yes, directly. In the Python, TypeScript, C#, Java, and Ruby SDKs, the `betas` option of the client-side refusal fallback middleware (itself in beta) names the betas that get added to each request the middleware handles. Its default is `fallback-credit-2026-07-01`. With an empty list the middleware adds no betas at all, and refusals then come back with no credit token. Remove the override, or put `fallback-credit-2026-07-01` back in the list.

This can't happen in the Go or PHP SDKs. Their middleware doesn't offer the `betas` option and sends `fallback-credit-2026-07-01` every time.